**When does a Claude Tag API credential update need the secret again? My C# job failed with `credential_auth_required`.**

Two kinds of update need it: one that lets the credential match more requests, and one that changes another field of `auth`. Send either without the secret and the Claude Tag API (beta, Claude Enterprise only) returns `credential_auth_required` with status `400`:

```text
auth: must include the secret in an update that lets the credential match more requests or changes another field of auth
```

Resend the same update to the Bundle's credential with the secret included in `auth`. Since you're on the C# SDK, that field is spelled `Auth`, as it is in Go.